Fatima, a QA engineer at a healthcare scheduling vendor, is writing a mock server so that tests of the staff-provisioning flow can run offline. She needs to know which status and body to fake when a person is added successfully, and her first guess is an empty reply.

The real call is the Claude API's Create Workspace Member endpoint (`POST /v1/organizations/workspaces/{workspace_id}/members`), which adds a user to a Workspace. On success it answers with HTTP 200 and a JSON `WorkspaceMember` object, such as:

```json
{
  "type": "workspace_member",
  "user_id": "user_01WxYzAbCdEfGhJkMnPqRsTu",
  "workspace_id": "wrkspc_01AbCdEfGhJkLmNpQrStUvWx",
  "workspace_role": "workspace_admin"
}
```

Fatima configures the mock to return status 200 with all four fields. The `type` value stays fixed at `"workspace_member"`, while `user_id`, `workspace_id` and `workspace_role` describe the particular membership, here a user added as `workspace_admin`.